**Choosing a Zoom Layers mode by who must be drawn**

A Zoom app that arranges several participants across the whole meeting view, visible to all attendees, needs a mode in which `drawParticipant` accepts any participant; in the Zoom Apps SDK Layers API that is Immersive Mode. An app that changes only one user's camera, draws that user alone and is seen by everyone on that person's feed belongs in Camera Mode. Support for `drawImage` and `drawWebView` does not separate the two, because the Zoom plugin's Layers API reference shows each mode offering both calls.